**Q: What's inside a single vertical's folder in the commerce-agents examples, say `examples/telecom/`?**

All four verticals (retail, travel, telecom, entertainment) in Anthropic's anthropics/commerce-agents repository follow one layout, so `telecom/` looks like the others.

The `api/` folder is one FastAPI process. It holds the two mock backends, the two agent configs in `agent_config.py`, the vertical's own routes and presentation extensions, and the merchant router, which is mounted under `/api/merchant`.

Next to it, `data/` has the fixtures that both backends load, and the vertical's README lists them.

Finally there are two Next.js apps, `storefront-web/` and `merchant-web/`. They carry that vertical's cards, views and tokens and are built over `web-shared`, the npm package that all the example web apps import.